`Participant` is the object that describes one person in a Zoom Video SDK for Web session. It has a numeric `userId`, a `displayName` string and an optional `avatar` string. Four booleans follow: `isHost`, `isManager`, `bVideoOn` and `muted`. The list is partial, since the interface has more properties than these seven.

```typescript
interface Participant {
  userId: number;
  displayName: string;
  avatar?: string;
  isHost: boolean;
  isManager: boolean;
  bVideoOn: boolean;
  muted: boolean;
  // ... more properties
}
```